**Worked example: is the firm's email connected?**

An advisor is using Claude for Financial Advisors, Anthropic's plugin of advisor workflows for Claude Cowork, and asks: "Our firm runs on Microsoft 365. Is our email connected right now?" The plugin's file `partials/connectors/email-examples.md` sets out how Claude should handle the question.

*What the list establishes.* The file lists two email systems, Gmail and Microsoft 365, and says the plugin ships a connector (a link to a third-party system) for both. Microsoft 365 is therefore a valid choice for the firm's email. Gmail would be equally valid, since the two names are offered as examples and the list expresses no preference between them.

*An answer the file rules out.* Replying "Yes, Microsoft 365 is connected, because it is on the plugin's email list" would break the instruction. The list says which systems exist and never which are connected.

*A second answer it rules out.* Telling the advisor that Microsoft 365 is not connected, with only the list as grounds, fails for the same reason. The file forbids reporting either status just because a name appears there.

*What Claude is told to do.* The only way to settle the question is to look for the system's tools in the current session. Claude should check whether Microsoft 365 tools are present and base its answer on what that check shows.

Had the advisor's firm used Gmail, the steps would be the same: the list confirms that a Gmail connector ships with the plugin, and a search for Gmail's tools in the session decides whether it is connected.